Unit 42 Frontier AI Defense is an expert-led service from Palo Alto Networks. It uses Claude Opus to find hidden vulnerabilities, map how they chain into critical attack paths, and build a roadmap for hardening against AI-enabled attacks. As Anthropic described it on May 21, 2026, the service pairs that exposure analysis with a benchmarked blueprint for machine-speed defense and with hands-on transformation work.